On a scratch machine, Greta aliased `claude` so that it always includes `--dangerously-skip-permissions`. Now she wants to check the supervisor that hosts her background sessions, and she worries that the alias will get in the way of `claude daemon status`.

Claude Code handles this case. `claude --dangerously-skip-permissions daemon <subcommand>` runs the `daemon` subcommand, so her aliased command expands to something that works:

```bash
claude --dangerously-skip-permissions daemon status
```

The allowance is narrow. Only a leading `--dangerously-skip-permissions` or `--allow-dangerously-skip-permissions` routes to `daemon` in this way. If any other flag comes ahead of `daemon`, the subcommand doesn't run. Should Greta later extend her alias with something like `--add-dir`, her `daemon` commands through that alias would stop running.